**I run my own Ultipa GQLDB server rather than using their cloud. I'm guessing the Ultipa plugin for Claude is useless to me, right?**

That guess is mistaken. The Ultipa plugin for Claude is a Model Context Protocol (MCP) server, and its marketplace listing describes it as serving both Ultipa Cloud and "any self-managed Ultipa GQLDB instance." A GQLDB deployment that you operate yourself is therefore one of the two stated targets, alongside the hosted Ultipa Cloud service. In either setting, the MCP server is the piece that exposes Ultipa's capabilities to Claude as tools it can call.